An AI assistant that needs to pull test scenarios, action words, test runs or project information out of Cucumber Studio can do so through a Model Context Protocol (MCP) server made for that testing platform. Retrieval of all four data types is what the Claude marketplace listing says the server enables. The plugin is called Cucumber Studio MCP.